Finding the optimal meeting time from attendee availability, by orchestrating Claude subagents, was one example Anthropic gave on May 30, 2024. Others were lifting names, dates, and amounts out of invoices so that less data is entered by hand, self-serve commands such as "cancel subscription" for teams, support chatbots that answer customer inquiries, and fewer errors and less time spent in data entry or file management. All of them illustrated tool use, the feature connecting Claude 3 models to external tools and APIs.